**Filtering Bedrock session events by time window**

*Time range filter on Bedrock Managed Agents events? And are the bounds inclusive?*

The beta List Events endpoint on Amazon Bedrock (`GET /anthropic/v1/sessions/{session_id}/events`) takes four optional query parameters, each a date-time string:

- `created_at[gt]`: after the given time, exclusive
- `created_at[gte]`: at or after the given time, inclusive
- `created_at[lt]`: before the given time, exclusive
- `created_at[lte]`: at or before the given time, inclusive

One detail is easy to miss. The names say `created_at`, but every one of these filters is checked against the event's `processed_at` value. If you resume reading from a timestamp, take it from an event's `processed_at` field, and use `created_at[gt]` to return only events after that moment.